A shared Claude Cowork live artifact runs on the viewer's access rather than the sharer's. Live artifacts are those made in Cowork before August 19, 2026. When someone opens one, it connects to that person's own connectors and data sources. If the viewer doesn't have access to an underlying data source, the affected part of the artifact shows an error instead of the sharer's data.